**Some cases got five reps and others got two. Do the five-rep cases count more in hillclimb's paired comparison?**

They don't, because each case contributes a single difference. To build a `PairedDelta`, the variant-versus-reference comparison in hillclimb's schema v2 `state.json`, reps are averaged inside each case first: the variant's rep mean minus the reference's rep mean. `mean` and the confidence interval are then computed across those per-case differences. Suppose case A yields 0.8 − 0.6 = 0.2 and case B yields 1.0 − 0.5 = 0.5; `mean` is 0.35 regardless of how many reps stood behind each number. A case enters only if both variants have it, and `n` is the count of such cases, not of reps.